Kenji, a student building his first Claude Code plugin, points a command at his analysis script the way he would in a terminal, starting the path with a dot and a slash. A classmate tells him that looks off, and he wants to know the right way.

The examples in the command-development skill (plugin-dev plugin, anthropics/claude-plugins-official) mark a relative path to a plugin script as wrong and list it among the common mistakes. They set the two forms side by side:

```markdown
# Wrong
!`node ./scripts/analyze.js`

# Correct
!`node ${CLAUDE_PLUGIN_ROOT}/scripts/analyze.js`
```

The `!` with backticks is bash execution inside the command. `${CLAUDE_PLUGIN_ROOT}` is the environment variable the skill uses for a portable path to the plugin's files. Kenji fixes his command by replacing the leading `.` with `${CLAUDE_PLUGIN_ROOT}` and keeping the rest of the path.